To show what the oncall-setup Mine step (Phase 1) drafts from a team's past incidents, Anthropic's oncall-kit repository includes a worked sample built around an invented web shop with a payments problem. The sample is a triage guide for incidents in which customers' cards are declined. Everything specific in it, including incidents such as INC-311, teams such as @payments-core and the time estimates, is made up for illustration. The guide lives in anthropics/oncall-kit on GitHub at `examples/run1-webshop/references-card-declines.md`.